# Troubleshooting: effort options are missing or unexpected in Claude Desktop on 3P

**Applies to:** Claude Desktop on 3P (third-party), version 2.110.0 or later.

**Symptom 1: a newer model shows no effort options in the picker.**

Effort options, along with model names and descriptions, come from Anthropic's signed model catalog. Check these points in order.

1. *Is `modelCatalogEnabled` set to `false`?* The app then makes no catalog request and reads only its bundled copy, which can leave a newer model without effort options until the app is updated. Unset means on, and the app fetches from `downloads.claude.ai`, or from `modelCatalogUrl` when that key has a value.
2. *Is `modelCatalogUrl` valid?* This key names a mirror inside your network. An invalid value disables fetching altogether, and the app will not retry against `downloads.claude.ai`. Use an `https://` address.
3. *Does the mirror redirect?* The app does not follow redirects, so configure the final address.
4. *Are both files present?* The mirror needs `https://downloads.claude.ai/model-catalog/v1/catalog.json` and its signature file. The signature must sit at your configured URL with `.raw-sig.json` added to the path.
5. *Was the file changed?* The app rejects a catalog that was edited or re-signed and stays on the last good copy it had. Mirror both files again, unchanged.

Neither catalog key is available in the Admin Console, so look for them in the MDM profile, the local configuration file, or the bootstrap server's response.

**Symptom 2: the default model starts at a different level than `defaultModelEffort` names.**

This can be expected behavior. When the default model does not offer the configured level, the app picks the closest level below it. When no level is below it, the app uses the lowest level that the model has.